Suppose the account under investigation belongs to one of a Claude Enterprise organization's owners, though not the primary owner. That person can be signed out like anyone else, and so can a `membership_admin` or someone whose custom role carries the permission to manage owners. Two routes exist. An owner or the primary owner can choose **Sign out everywhere** on the Members page, or a script can call the Admin API's beta `POST /v1/organizations/users/{user_id}/sign_out` with a key that has the `write:members` scope.